**Q: We maintain a spreadsheet of what each model supports, and someone updates it by hand at every release. Could a script fetch this for Claude Fable 5.2 instead?**

It can. Claude Platform's Models API lets code query limits and capabilities programmatically, and that includes Claude Fable 5.2, whose model ID on the Claude API is `claude-fable-5-2`. The model's published limits are a context window of 1M tokens and a maximum output of 128K tokens on the synchronous Messages API. Your script can ask the Models API about the model's limits and capabilities and fill in the spreadsheet from the result, which removes the manual copying step.